Scanning a list of Claude documents for titles that begin with "Claude Mythos" turns up just one, the Claude Mythos Preview System Card (https://www.anthropic.com/claude-mythos-preview-system-card), which covers Claude Mythos Preview alone. Three more exist, with titles that put Fable first. Claude Mythos 5 is in the Claude Fable 5 and Mythos 5 System Card, Claude Mythos 5.1 is in the Claude Fable 5.1 and Mythos 5.1 System Card, and Claude Mythos 5.2 is in the Claude Fable 5.2 and Mythos 5.2 System Card.